**ToolUniverse has a "Verified" tag in the Claude marketplace. I take that to mean Anthropic confirmed who the developer is. Is that right?**

Yes. The ToolUniverse plugin's listing in the Claude marketplace shows its developer tier as "Verified," and the listing explains the term directly: "Verified plugins come from developers whose identity Anthropic has verified." The label is a statement about the developer. For ToolUniverse, it tells you that Anthropic has verified the identity of the developer behind the plugin. The definition given on the listing speaks of developer identity, so that is what the Verified tier on ToolUniverse should be read as saying.